# How to build a read-only analyzer subagent in Python

This recipe uses the Python Claude Agent SDK to define a subagent, a separate agent instance that the main agent delegates to through the `Agent` tool. The subagent examines code but can't modify files or run commands.

**1. Define the subagent.** Import the names from `claude_agent_sdk`, put an `AgentDefinition` in the `agents` option, and set its `tools` to `["Read", "Grep", "Glob"]`. That list omits Edit, Write, and Bash. Enabling `memory` on the subagent would add Read, Write, and Edit, so leave it disabled here.

```python
import asyncio
from claude_agent_sdk import query, ClaudeAgentOptions, AgentDefinition


async def main():
    async for message in query(
        prompt="Analyze the architecture of this codebase",
        options=ClaudeAgentOptions(
            allowed_tools=["Read", "Grep", "Glob", "Agent"],
            agents={
                "code-analyzer": AgentDefinition(
                    description="Static code analysis and architecture review",
                    prompt="You are a code architecture analyst. Suggest improvements without making changes.",
                    tools=["Read", "Grep", "Glob"],
                )
            },
        ),
    ):
        if hasattr(message, "result"):
            print(message.result)


asyncio.run(main())
```

**2. Account for growth.** The timing and number of subagent spawns are up to Claude. Subagents can also spawn their own subagents, so a single prompt may turn into a tree of agents. Every subagent sends its own API requests, and those requests add to the query's `total_cost_usd`.

**3. Bound the run.** Three limits are available: how deeply subagents nest, how many run at once, and how much the whole query spends. Depth and concurrency are environment variables passed through the `env` option, and spend is a query option.

**4. Check the SDK version.** Use Python SDK v0.2.127 or later (TypeScript SDK v0.3.219 or later), the releases that bundle Claude Code v2.1.219 or later. Some limits are missing or have different defaults on earlier releases, so upgrade before depending on them.